**Timeline of a migration under the code-migration skill**

The `code-migration` skill in Anthropic's anthropics/code-migration-kit-with-claude-code repository moves a codebase to a new language in six steps, with work before the first and after the last.

**Before Step 1.** A judge, meaning a check that exercises old and new code through the public surface, has to exist. Where the current test suite imports internals, `prompts/00b-judge-setup.md` builds a portable parity harness, which is validated against the original code and against deliberately broken code. Claude is told to stop at that gate.

**Step 1, create the map and the rules.** The closing action of prompt 01 generates `migration/manifest.tsv`.

**Step 2, stress-test the rules.** Translation waits for this step's sign-off.

**Step 3, translate everything.** Claude is instructed to confirm that `migration/manifest.tsv` exists and then to run `prompts/04-translation-kickoff.md`, using `scripts/queue_runner.mjs` as the queue.

**Step 4, compile.** An empty translation queue triggers `prompts/05-survey-build.md`: a survey build comes first, a machine queue second, and fixers without compiler access last. If Step 4 dissolved into Step 3, this stage is skipped altogether.

**Step 5, run it.** Hello world, then smoke.

**Step 6, match behavior.** The work is an inherited suite burndown, or else a parity referee against the old code.

**After Step 6.** The done-gate must pass with both counts documented, as Step 6 of the kit's README describes. Then `prompts/06-post-parity.md` gathers the port markers and classifies each as fix-now or document-and-close. Fixes go out one by one, each as its own flagged change proved by a parity re-run, and the phase finishes at its own gate.